A listed batch price of $7.50 per million input tokens and $37.50 per million output tokens identifies two retired Opus models in Message Batches API pricing. The one whose retirement excludes both Bedrock and Claude Models on Google Cloud (Google managed) is Claude Opus 4.1. The other, whose only exception is Claude Models on Google Cloud (Google managed), is Claude Opus 4.